**Reference passage: hook behavior in Claude Code after versions 2.1.301 and 2.1.302**

Hooks run in response to events in Claude Code, and two consecutive releases in October 2026 adjusted rules around them. The rules apply to different kinds of hooks and should not be mixed up.

The first rule concerns prompt hooks and agent hooks. Version 2.1.302 (October 16, 2026) set a ceiling of 12 running at once, counted for one event. Any further hooks of that event wait their turn. A project that attaches 20 prompt or agent hooks to one event therefore sees at most 12 of them active at any moment.

The second rule concerns hooks that belong to a mod, an extension with its own hooks and drawn interface elements. A mod hook can carry a `.catch` handler. Version 2.1.301 (October 15, 2026) restricted that handler to two triggers, the hook throwing and the hook timing out. When the hook's own calls raise events beneath it, those events bypass the hook, and its `.catch` is never asked.

A third change from 2.1.301 matters to mod code that writes environment variables through `$.env.set`. The call resolves in one of two ways:

| Outcome | Resolved value |
|---|---|
| Variable set or unset | `{}` |
| Write not made | `{ deny }`, giving the reason |

A refused write thus arrives as a resolved value, and the mod has to read `deny` to learn why nothing changed.